**Q: I'm new to this. We run Claude on Google Cloud Agent Platform and were approved for the Cyber Verification Program. What do I have to set up?**

Three things for each project: link it, turn on your tier, and set up data sharing.

In Anthropic's Verification Portal, link the project under Linked accounts, then go to Programs and turn on your Cyber Verification Program (CVP) tier. Next, open the Claude model in Model Garden and accept the Advanced AI Safety Addendum. Finally, turn on data sharing for each model and location you use by setting `dataSharingEnabledProvider` to `ANTHROPIC` with Google's `setPublisherModelConfig` API.

Approval doesn't enable CVP on this platform by itself, and turning on the tier isn't the last step.